**Q: I thought the Claude Service partners directory just split firms into "Preferred" and "Select". Isn't that the whole scheme?**

No, there are three tiers. The Service partners directory in the Claude marketplace, which lists certified experts who help organizations roll out Claude, groups firms as Global Premier, Preferred and Select. Accenture, for example, is Global Premier, Caylent is Preferred and 10K Advisors is Select. A partner can also carry a "Reseller" label in addition to its tier. Classmethod, a Japanese cloud integrator, shows this: its entry is marked both Preferred and Reseller.